**The Name field of a Claude Code Desktop scheduled task**

The **Name** field in Claude Code Desktop's **New scheduled task** dialog does more than label the task. Desktop converts the entered text to lowercase kebab-case, meaning lowercase words joined by hyphens, and uses the result as the name of the task's folder on disk. Because of that, each scheduled task needs a name that no other task of the user's already has.